**Take this project delete out of the automatic retry loop**

Resending changes nothing when a person has to act first. A thread connected to the project owner's computer needs one of three steps from that owner before the delete is sent again: delete the thread, resolve it, or disconnect the computer from it in Claude. Deleting the whole project in Claude is usually open to the owner too, with the caveat that some sessions can remain. The last resort is your Anthropic representative, given the `request-id` response header. All this applies to the Claude Compliance API 409 "sessions attached to it that this API cannot delete", in the new projects experience.